Hooks, the plugin components that make something happen automatically on certain events, get three design questions in Phase 3 of Anthropic's create-cowork-plugin skill. The first asks which events to use, with PreToolUse, PostToolUse, Stop and SessionStart named among the possibilities. The second concerns behavior: validate, block, modify or add context. The third is whether the hook is prompt-based, meaning LLM-driven, or command-based, meaning a deterministic script.